"After launch" is the second part of the Claude Academy course "Introduction to evals", and it holds exactly one lesson: "Evals in production: CI, batch, and drift". The title places evals in a production setting and names three subjects, which are CI, batch, and drift. This lesson follows the three lessons of the "Before launch" part and comes directly before the course quiz.